**I've picked the journal I want to submit to. What should I ask Claude about its AI rules so that I don't miss anything?**

Claude Academy's AI Fluency for Scientists course (beta) has you ask for the link and five answers drawn only from that policy:

```
Find the AI policy of [a journal you'd like to submit to] and give me the link. Answer the five questions below from that policy only, not from what you already know.

1. Do I have to disclose that I used AI, and where does the disclosure go?
2. Which uses have to be disclosed, and which don't?
3. Can an AI tool be listed as an author, and who is responsible for the content?
4. What does it say about figures, images or data made with AI?
5. May I use AI when I review manuscripts for them?
```

Afterward, open the policy yourself and check the answers against it.